**Q: Experienced Terraform user here. I believe the endpoint address in Anthropic's webhooks data source is flagged as a sensitive value. True?**

True. In the `anthropic_beta_organization_webhooks` data source, which belongs to the Anthropic Terraform provider (`anthropics/anthropic`, in public beta), the address is the `url` attribute on each entry in `items`. It holds the HTTPS URL that deliveries are sent to, and its schema type is String, marked Sensitive.

Of the nine attributes on an entry, `url` is the only one with the Sensitive marking. Others, such as `id`, `name` and `state`, are plain Strings. Like the rest of the entry, `url` is read-only in this data source.